The interleaved thinking model list, covering Claude's reasoning between tool calls, is the same on Microsoft Foundry (hosted on Anthropic) as on Claude Models on Google Cloud (Google managed). Available on the Messages API are Claude Fable 5.2, 5.1 and 5, Claude Mythos 5.2, 5.1 and 5, six Claude Opus models (4.6, 4.7, 4.8, 5, 5.5, 5.6), four Claude Sonnet models (4.6, 5, 5.5, 5.6) and Claude Haiku 5.5. Claude Opus 4.5 and Claude Haiku 4.5 are in beta on both and need deprecated extended thinking.